**My WordPress theme already has its own repo. Can WP Repo Standard still help, or is it just for brand-new projects?**

It can help. The adopt command of WP Repo Standard, a plugin in the Claude marketplace, is meant for repos that already exist, and it accepts themes as well as plugins:

```
/wp-repo-standard:adopt
```

Running it brings the existing WordPress plugin or theme repo up to the wordpress-plugin-boilerplate standard. Among other things, its listing says it adds ignore files, automatic versioned releases and a deploy workflow with an on/off switch. Starting a new plugin from the boilerplate is the job of a different command, `/wp-repo-standard:new`.